Dmitri does code audits and keeps a user-level subagent in Claude Code with its own system prompt and a restricted set of tools. In the terminal he starts entire sessions under it with the `--agent` flag. In the Claude Desktop app he has been pasting the audit instructions into his first message, which does nothing to limit the tools.

The Code tab offers a direct equivalent. In a new local session, he types `@` and selects the user-level subagent. The whole session then runs with that subagent's system prompt and tool restrictions.

Two conditions apply. This method is for a new local session and a user-level subagent. The session also runs on the model shown in the model picker, in the row under the prompt box, so Dmitri should choose the model he wants there.